A version number of 5.6 is no guarantee that a Claude model is listed for system instructions inserted mid-conversation. One platform lists Claude Sonnet 5.6 for mid-conversation system messages in the Messages API but leaves out Claude Opus 5.6. Its Opus entries are 4.8, 5 and 5.5, and it also names Claude Sonnet 5.5 and Claude Haiku 5.5, for six models in total. That platform is Microsoft Foundry (hosted on Azure).